An agent is asked to research something wide-ranging on the web and return a many-row table, and the grade depends on the table's completeness and accuracy. Anthropic tested Claude configurations on 200 problems of this kind, running each configuration 3 times, on August 1 to 2, 2026, for its Claude Platform cost measurements. The benchmark is WideSearch, introduced in the 2025 paper by Wong et al., "WideSearch: Benchmarking Agentic Broad Info-Seeking" (arXiv:2508.07999).